# Glossary: limits and conditions in Claude for Legal plugins

These terms come from the README of Anthropic's Claude for Legal repository (anthropics/claude-for-legal).

**Learning mode.** This is the stance of the `law-student` plugin, described as "learning mode, not answer mode." The README says the plugin never writes the answer for the student. It provides study planning, exam forecasting, bar prep, flashcards, cold-call prep, IRAC grading, outline building, case briefing and Socratic drilling.

**Pedagogy posture.** In `legal-clinic`, the supervisor guide for each practice area has a posture of assist, guide or teach. The plugin, which the README says is built within ABA Formal Op. 512, also covers professor setup, a student semester ramp, structured intake with cross-area issue spotting, deadline tracking with malpractice-aware caution, memo scaffolds, routine and plain-language client letters, and semester handoffs.

**License gate.** The `legal-builder-hub` plugin, which vets community legal skills, applies a license policy that varies with deployment context: personal, firm-internal or product-embedding.

**Freshness gate.** The same plugin tracks whether regulations, statutes or procedures bundled with a skill have passed their verification window, and it issues a warning at invocation.

**External plugin.** Any plugin under `external_plugins/` is built and maintained by its vendor. Installation works through the Claude for Legal marketplace as usual, while the vendor owns the code, connector and support channel.

**Westlaw Deep Research.** Thomson Reuters supplies this through its external plugin `cocounsel-legal`. A run covers up to three U.S. jurisdictions and yields fully cited reports spanning caselaw, statutes, regulations, Practical Law and secondary sources. A CoCounsel Legal subscription with the MCP connector enabled is required, and the connector uses OAuth.